Tomasz runs the backend of a podcast-hosting service. Its show-notes agent is about to start executing commands on the company's own servers, and he has blocked out a day to reissue the app's API key, rebuild the agent's skills, and reconnect its MCP servers.

He can free up that day. When a Claude Managed Agents (beta) workload moves from a cloud environment, where Anthropic runs the sandbox, to a self-hosted sandbox, the application's credentials carry over. That holds for an API key, AWS credentials, and Google Cloud credentials alike. Skills and MCP servers come along too, and Anthropic, not the worker, is what connects to those MCP servers.

His time goes to the new pieces: a `self_hosted` environment and a worker, the program that carries out bash and file tool calls. On the Claude API, he also generates an environment key for the worker in the Claude Console.